`usage_report/messages` and `cost_report`, the two legacy reports under `/v1/organizations/` in the Claude Admin API, are not offered everywhere.

| Platform | `usage_report/messages` | `cost_report` |
| --- | --- | --- |
| Claude Console organization | Yes | Yes |
| Claude Models on Google Cloud (Anthropic managed) | Yes | No |
| Claude Platform on AWS | No | No |

These reports have no date floor, so the table also shows where they can supply history from before 2026-01-01 or from more than 456 days back, which the beta Usage and Cost Analytics API can't reach.